**Writing a post-deploy smoke test for our self-hosted Claude Managed Agents servers. Is grepping the log for `upstream credential resolved` enough to mark a provider change as good?**

It covers only half of what you need. After you change `inference.provider` (the setting that chooses where model calls go) and restart, this line shows that the server found a credential for the provider. Here it is for Amazon Bedrock:

```text
level=INFO msg="upstream credential resolved" provider=bedrock
```

The line doesn't prove that your account has any particular model enabled. A missing model shows up only as a `session.error` on the first turn that uses it. Keep the grep as your credential check, then have the smoke test run a turn on each model that your agents name and watch for that event.